False passes and false fails do unequal damage in the model × effort cost walk, the eval-driven search for a cheaper Claude tier and effort cell. A false pass is a lucky score that sets the incumbent cost c* and prunes the true winner. The final confirm exposes the error only after the pruned cells are gone, and a lower tier failing says nothing about whether the pass above it was real. A false fail is cheaper, since it just sends the walk one cell to the right.